**Q: As the admin, can I make sure developers can't add their own allowed domains on top of our list? Our agents use the TypeScript Agent SDK.**

Set `allowManagedDomainsOnly`, a boolean in `SandboxNetworkConfig`, the sandbox's network configuration. It defaults to `false` and is managed-settings only. From the TypeScript Agent SDK, you pass it through the `managedSettings` option.

Once it is set in managed settings, only two kinds of allow entry are honored, and both must come from managed settings: `allowedDomains` entries and `WebFetch(domain:...)` allow rules. Allow entries from user, project, or local settings are ignored, so a domain that a developer allows in any of those places doesn't extend your list.